A contributor to the Anthropic SDK for Java can run `./gradlew test` without a JDK 8, because the two checks that need one are skipped locally in its absence. Any JDK 8, such as Temurin 8, enables them. Silent skipping cannot happen in CI, where a JDK 8 is always provisioned and a missing one causes a failure. The checks concerned are the Java 8 and Kotlin consumer checks, which pick their JDK 8 through Gradle toolchains and belong to the `anthropic-java-ecosystem-test` module of anthropics/anthropic-sdk-java.